`--version` is the last test of the remote server and Claude Code preinstalled on a Linux host for Claude Desktop SSH remote sessions. Use it only after the owners, modes and checksums of the files and folders all match what is expected. Signed in as an SSH user, with `HELPER` set to the remote server's version and `CODE` to Claude Code's version, run:

```bash
P=/usr/libexec/claude-desktop-ssh
"${P:?}/srv/${HELPER:?}/server" --version
"${P:?}/ccd-cli/${CODE:?}" --version
```

Each command prints the version set in `HELPER` or `CODE`.